**What error types do I match on with Anthropic's Rust SDK? Is a failure during streaming the same type as a failed request to the Claude API?**

No, there are two types, both exported from the root of the `anthropic` crate. A call that fails gives you a `CallError`. A stream that has already started and then fails gives you a `StreamError`.

| Failure | Failed call | In mid-stream |
| --- | --- | --- |
| Error from the API | `CallError::Api(error)` | `StreamError::Event(error)` |
| Client timeout | `CallError::Timeout(error)` | `StreamError::Timeout(error)` |
| Connection failure | `CallError::Connection(error)` | `StreamError::Connection(error)` |

`CallError::Api(error)` matches every error response, whatever its status. `StreamError::Event(error)` is for an error event delivered inside the stream. A client timeout means that the SDK stopped waiting. Streaming code should handle both types.